Every model call at an agricultural sensor company already runs through Amazon Bedrock, and the platform group wants the new soil-report agent to follow the same route. The developer is unsure which way of running Claude Managed Agents allows that.

Self-hosted Managed Agents does. Two needs point to it. One is a choice of inference provider: model calls must go to Amazon Bedrock, Claude Models on Google Cloud (Google managed), Microsoft Foundry, or your own model gateway. The other is storage: you must keep agents, sessions, and session history on your own infrastructure. Either need is sufficient.

Had the developer only wanted the agent's tools to run on company machines, self-hosted sandboxes would be the right option, with Anthropic running the service and the model. Before deciding, she should confirm that the agent needs none of the features found only on the hosted service.